**Case study: a nightly Claude Managed Agents job with nobody watching**

A scheduled Python script asks an agent to tidy a repository overnight. The agent's toolset uses the `auto` permission policy, and its author assumed that no call would wait for approval. That is incorrect: under `auto`, a call for which no determination was made pauses with `evaluated_permission == "ask"`, just as calls do under `always_ask`. The script has to answer, and with no person present the answer is `deny`.

```python
with client.beta.sessions.events.stream(session_id=session.id) as stream:
    client.beta.sessions.events.send(
        session_id=session.id,
        events=[{"type": "user.message",
                 "content": [{"type": "text", "text": "Remove unused imports"}]}],
    )
    for event in stream:
        if event.type == "agent.message":
            for block in event.content:
                if block.type == "text":
                    print(block.text, end="", flush=True)
        elif event.type in ("agent.tool_use", "agent.mcp_tool_use") and event.evaluated_permission == "ask":
            client.beta.sessions.events.send(
                session_id=session.id,
                events=[{"type": "user.tool_confirmation",
                         "tool_use_id": event.id,
                         "result": "deny"}],
            )
        elif event.type == "session.status_idle":
            if event.stop_reason.type != "requires_action":
                break
        elif event.type == "session.status_terminated":
            break
```

The script enters the SSE stream as a context manager, sends its `user.message` while that stream is live, and only then starts iterating. The job's log is built from `agent.message` events, by printing `block.text` for each block of type `"text"`.

The confirmation names the paused event through `tool_use_id` and carries a `result` of `"allow"` or `"deny"`. In an attended run, the developer replaces the fixed `"deny"` with approval logic that asks a person or applies a rule. The listing handles one connection; the deployed job also reconnects until the turn-ending status arrives.